The quote-build skill of Claude for Manufacturing, a plugin in Anthropic's claude-plugins-official repository, does not ask the estimator for labor, burden and margin rates every time it builds a quote. It resolves them from values that are already on file. Those rates are commercially sensitive, yet the plugin's `onboarding` skill records the actual numbers during setup. It does not settle for a pointer to the person who holds them.